**Pre-Injury Average Weekly Earnings: DXC's Workers' Compensation Case**

Workers' compensation pays an injured worker during recovery, and the amount depends on a figure called pre-injury average weekly earnings. The figure averages 52 weeks of gross earnings. Anthropic's customer story about DXC Technology, which runs core systems for the global insurance industry, presents the calculation of this one number as DXC's clearest example of advancing AI with Claude.

Bill Pieroni, DXC's Global AI, Strategy & Growth Executive, called the figure "the number the whole claim rides on." He explained its weight this way: "It drives every weekly payment that follows. It's highly regulated and it's unforgiving." According to the story, projects tend to fall months behind getting the calculation right.

DXC's approach was to give Claude the materials that govern the calculation. "We fed Claude the regulations, the legislation, documented rules, our system algorithms, and our own DXC calculators," Pieroni recalled. From those five kinds of input, the team stood up a working Smart App, DXC's term for a purpose-built agent that does a single job, in eight hours. The story does not name the Claude model version that DXC used.

Pieroni tied the importance of those hours to the people waiting for payment. "These are injured people," he said. "This is making a real difference. These people need this money. They can't wait for it." He also described the motive in his own terms: "It's not about compliance. It's about doing the right thing for the insured."